A marketing agency's office manager emails everyone: "Until the gateway is fixed, start new sessions and approve each step yourself." It helps most people, but a copywriter and a web designer still see failed turns. The agency uses Claude Desktop on third-party (3P), and its LLM gateway rejects requests that ask for the provider's Auto mode review.

Starting new sessions in **Manual** mode is a valid workaround, but it doesn't cover every case. In the Claude tab on Claude Desktop 19.28495.1 or later, it may not help, because **Manual** mode asks for the review too. And after the built-in safety check ends, new **Manual** sessions also ask for the review when Claude can act in a browser or the preview pane. For those users, an administrator can turn off both **Allow Auto mode** (`autoModeEnabled`) and **Server-side Auto mode checks**, then have users quit and reopen the app.